A manufacturing engineer inherits a colleague's comparison sheet for four weld-cell layouts. The percentages add up to 95, and one layout has a blank under cost. He is tempted to rescale the numbers and pencil in a reasonable guess.

The trade-study-report skill in the Claude for Manufacturing plugin does neither quietly. When it loads a trade study matrix of criteria, weights, options and scores, Claude validates that the weights sum to 100. If they don't, it reports that and does not normalize silently. It also checks that every option is scored against every criterion. Where a cell is empty, it reports the gap and never imputes a score. The skill's reasoning is that "an unscored cell is a finding, not a zero," and that filling it with a guess is the failure this check exists to prevent.